No particular evaluation framework is required to measure a Claude app. A project organized around pytest can get its eval as a pytest suite, another can get a CLI, and the most common form is a plain Python script. The existing layout of the codebase guides the choice. Whatever form it takes, the piece that feeds each example input to the app is called the runner, and `/claude-api build-eval` in the `claude-api` skill builds it to match the user's stack.